**What a forced schema failure leaves untested**

Handling for truncated JSON and for strict tool calls goes unexercised when you force a Claude API structured outputs failure with a self-referencing schema. Streamed or not, the response's `content` is either empty or just thinking, and normal billing applies. Recursion is unsupported in structured outputs schemas; the API accepts this one, and it should serve this test alone.

```json
{
  "type": "object",
  "properties": {
    "next": { "$ref": "#" }
  },
  "required": ["next"],
  "additionalProperties": false
}
```

Its purpose is to produce `schema_enforcement_failed`, a stop reason that models later than Claude 5.5 can return.